**I was going to set `no_minor_upgrades` to pause GKE while we move our sandboxes off `v1alpha1`. We're on an early 1.36 patch. Good enough?**

Not for that version. When you migrate self-hosted Claude Managed Agents sandboxes to the Agent Sandbox add-on's `v1beta1` API, the maintenance exclusion that holds GKE's automatic upgrades depends on what the cluster runs:

| GKE version | Exclusion |
| --- | --- |
| 1.35, or a 1.36 patch from 1.36.3-gke.1767000 | `no_minor_upgrades` |
| An earlier 1.36 patch, or 1.37 | `no_upgrades` |

If your patch is earlier than 1.36.3-gke.1767000, configure `no_upgrades`. GKE limits the length of that exclusion, so plan the work around its end date. With either type, finish the move before the exclusion ends.